A fintech platform team is porting a Ruby admin script to Rust and Go, and field names copied from the JSON don't line up with the new code. The script manages domain entries (a Bundle's allow and block rules) through the Claude Tag API, which is in beta for Claude Enterprise organizations only. Each SDK language names some fields differently.

In Rust, `match` becomes `request_match`, so the condition field is `request_match.condition`. Ruby's name for `methods` is `http_methods`, which Go writes as `Methods`. C# and Go capitalize names: `Match`, `Action`, `Hosts`, `PathPatterns`, and `BundleDomainID` for the ID that a delete returns. If the team later adds Java or PHP, both use camelCase such as `pathPatterns` and `readOnly`. Those two differ on ID suffixes: Java has `bundleDomainId`, and PHP has `bundleDomainID`.